Rosa runs a small landscaping business and uses Claude in a browser tab. Her quotes and supplier lists live in folders on her laptop, so every job means uploading a file, copying the answer out and saving it by hand. She wonders whether installing something would help, and whether she would lose her existing chats and projects.

The Claude desktop app fits. It is available for Mac, Windows and Linux (beta), and it puts Claude on the computer itself. Claude can then open from any app with a shortcut, work in more of her apps and websites, and read, edit or save files directly in her folders.

Rosa gives nothing up by installing it. Conversations, projects, memory, skills, uploads, voice and connectors (email, calendar, Slack, Drive) work the same on the web, on her phone and in the desktop app.